`AnthropicOkHttpClient.fromEnv()` is the default way to create a Claude API client in the Anthropic Java SDK. It returns an `AnthropicClient` whose credentials come from the environment. For local development it is preferred over hardcoding an API key. The two classes sit in different packages, so both imports are needed.

```java
import com.anthropic.client.AnthropicClient;
import com.anthropic.client.okhttp.AnthropicOkHttpClient;

AnthropicClient client = AnthropicOkHttpClient.fromEnv();
```